A freelance developer is about to connect a client's inventory search to a team of agents. Before writing any tool, she wants proof that spawning, reporting and timing work, and she is puzzled that the starter code asks about sorting algorithms.

That question is the end-to-end test in the Python Claude Cookbook notebook "Multi-agent teams under latency pressure and budgets" (September 18, 2026). It is one short run that checks the wiring before you add your own tools, not an example task to imitate.

`TASK_TOOLS`, the list for your own tools, is empty during the test, so the team works from the model's own knowledge (`claude-fable-5-1` by default). To give you something to inspect, the question explicitly tells the lead to spawn one helper each for quicksort, mergesort, heapsort and timsort, then combine the four reports in a small table. She supplies her own tools, prompts and question afterwards.